Midway through a quote, a senior estimator remembers that a new cover plate is close to a different part the plant modeled before, and names that model as the starting point. The intake form had listed the line as a plain drawing job.

The rfq-to-quote skill of Claude for Manufacturing handles this under path classification, called R1. Claude first reads `geometry_path` from the intake form line. Where the form has no `geometry_path`, it classifies from `source_documents` and says so. When the design step finds something intake could not see, the skill has Claude reclassify and record why.

Here the estimator named a different part's model on file, which turns a C2 line (built from the drawing) into a B line (adapted from a prior part's model). Had he named an earlier revision of the same part, the line would have stayed C2, because that never triggers the change.